Three kinds of run are illustrated for the regulatory-feed agent in Anthropic's claude-for-legal repository: the default weekly sweep, a deep check aimed at one specific development, and gap analysis on a flagged item. They appear in `steering-examples.json`, with the weekly sweep first. Getting the agent in place beforehand takes values for `ANTHROPIC_API_KEY` and `GDRIVE_MCP_URL`, followed by one script call that names the template, Reg Monitor:

```bash
export ANTHROPIC_API_KEY=sk-ant-...
export GDRIVE_MCP_URL=...
../../scripts/deploy-managed-agent.sh reg-monitor
```